**We planned one giant Agent Skill to cover a whole multistep workflow, because I assumed Claude handles one Skill per task. Right?**

That limit isn't how Agent Skills are designed. Composing capabilities is one of their key benefits: several Skills can be combined for a complex, multistep task. You can therefore let separate Skills cover separate parts of the workflow.

Each Agent Skill is a reusable, filesystem-based resource that gives Claude domain-specific expertise in three forms: workflows, context and best practices. That material is what turns a general-purpose agent into a specialist. A task that touches several domains, such as working in a spreadsheet and then producing a slide deck, can draw on more than one Skill.